Overnight, a database consultancy has Claude Opus 5.5 rewrite large stored-procedure files into a new dialect. Some converted files run to about 200K tokens, so an engineer cuts the work into pieces and stitches the answers together with a fragile script.

The ceiling she is working around belongs to the synchronous Messages API, where Claude Opus 5.5 produces at most 128K output tokens. Since nobody waits on these jobs, the Message Batches API fits better. There, Claude Opus 5.5 supports up to 300K output tokens when the request carries this beta header:

```
output-300k-2026-03-24
```

A 200K-token conversion then sits within the limit for one response. The higher limit is in beta and applies on the Message Batches API with the header; her interactive preview tool, which calls the Messages API synchronously, remains capped at 128K tokens.